The deploy job for a ferry operator's schedule assistant signs in without trouble, yet `ant apply` refuses to touch a single agent. The credentials were borrowed from another team's pipeline and resolve to a different workspace.

`ant apply`, the `ant` CLI command that creates and updates Claude API resources from files, records where those resources live in its lockfile, `claude-lock.json`. The `origin` block there holds the organization and workspace, and the command refuses credentials that resolve to any other organization or workspace.

The fix is to give CI an identity that reaches exactly the organization and workspace named in the lockfile. Workload Identity Federation is the recommended way to authenticate the job, in place of a stored API key. In GitHub Actions, the job requests an identity token from GitHub, and a federation rule enabled for the lockfile's workspace lets it exchange that token.